Existing logs were not enough to explain a strange deployment that arrived one weekend for Carvana's customer verification team. The result, as Anthropic's customer case study tells it, was a pull request adding better logging to the monitored system. That pull request was opened by the AI the team had placed in its Slack channel for software releases and errors, Claude Tag.